The listener-creator skill in Anthropic's Email Agent Demo declares its permitted tools in the frontmatter, the metadata block at the top of its `SKILL.md` file. Four tools are listed: Write, Edit, Read and Glob. The skill's job is to create TypeScript listener files that react to email events, and the relevant frontmatter lines read:

```yaml
name: listener-creator
allowed-tools: Write, Edit, Read, Glob
```